To keep a reminder fresh, a grant-writing tool on `claude-fable-5-1` lifts "stay within the funder's word limits" out of the history before every call and pastes it at the very end. The reminder was first repeated just after the long conversation had been summarized.

Compaction on the Claude API (beta header `compact-2026-09-04`) calls for something simpler. The first request after compacting carries the compaction block, any kept turns (the turns that follow the block), the `user` message, and then the `role: "system"` message restating the instruction. From then on those entries stay as they are. Claude's reply and every later turn are appended after the system message:

```text
compaction block
kept turns
user message
system message (the reminder)
new turns, in order
```

The relocation step should be deleted, and the system message left where it was first sent.